A successful test email proves that the SMTP server accepted a message, but an operator of self-hosted Claude Managed Agents also needs to know that the servers themselves are using the email settings. That confirmation appears when a server starts: look through the startup log for `risk detection digest email: on`. With that found, you can go on to turn on risk detection for your agents.